`/sprint-planning` is the command that runs the sprint-planning skill in the product-management plugin from Anthropic's anthropics/knowledge-work-plugins repository. Its usage line is:

```
/sprint-planning $ARGUMENTS
```

Here `$ARGUMENTS` stands for what the user supplies after the command. The skill's front matter describes the expected input with this hint:

```
argument-hint: "[sprint name or date range]"
```

The argument therefore identifies the sprint either by its name or by its dates.